**Rate limits for Plugins API reads**

Plugins API read calls draw on the Admin API's rate limits, even when they are authenticated with a Compliance Access Key carrying `read:compliance_org_data`. The Plugins API, which covers a Claude Enterprise organization's plugins and plugin marketplaces, belongs to the Admin API. Listing plugins or downloading a version's files with such a key does not count against the Compliance API's rate limits.